While tidying a calendar scheduling agent on Claude Opus 5.6 (`claude-opus-5-6`), a developer spots content blocks with nothing in them. They look like clutter, so she writes a filter that drops them from the history before the next request.

That filter should go. The blocks are `thinking` blocks, and they look blank because of the `display` field of the `thinking` parameter. Its value `"omitted"` leaves each block's `thinking` field empty, and it is the default on Claude 4.7 and later models and on Claude Mythos Preview. Even when the field is empty, the block must be passed back to the Claude Messages API.

The simple way is to send the response's whole `content` array, unchanged, as the `assistant` message, then add the next `user` message. If she wants readable text in those blocks, `display: "summarized"` returns a summary of the thinking.